**Q: I'm writing the validation step in an MCP client. Which `x-mcp-header` strings make a tool definition invalid on their own?**

`x-mcp-header` supplies the `{Name}` in the `Mcp-Param-{Name}` header that carries a tool parameter over Streamable HTTP. The conformance tests of MCP SEP-2243 (created 2026-02-04) say a client MUST reject the tool definition for each of these values:

```
"x-mcp-header": ""                 (empty)
"x-mcp-header": "My Region"        (space)
"x-mcp-header": "Region:Primary"   (colon)
"x-mcp-header": "Région"           (non-ASCII character)
"x-mcp-header": "Region\t1"        (control character)
```

These checks apply to the header name in the schema. Parameter values follow separate encoding rules and can contain spaces or non-ASCII text. SEP-2243 is a historical record, so compare your validator with the current MCP specification.